A technical co-founder preferred practice to listening and wanted to know how Anthropic teaches its own people to build agents. The workshops at Code with Claude London: Extended, on 20 May 2026, offered that. Anthropic described them as the same hands-on sessions it uses to train its own technical staff, adapted for attendees.

The topics, as Anthropic listed them, were shipping a first managed agent, giving it memory, writing evals (evaluations) that move the score, and composing multi-agent systems. A live agent battle then put it all to the test. These were laptops-open workshops from Anthropic's Applied AI team, so the co-founder would be working on her own machine during them.